Every morning, a solo game developer opens Claude Code and pastes in a text file of reminders: how he likes commits worded, what he corrected yesterday, which patterns his project follows. Keeping that file current has become a chore.

Claude Code has a built-in memory system, and its auto-memory feature handles this job. Auto-memory automatically saves preferences, corrections, and patterns between sessions, which are the three kinds of things in his text file. To configure the memory system, he runs this command in Claude Code:

```
/memory
```

The saving is automatic, which sets auto-memory apart from the `CLAUDE.md` instruction files that he maintains by hand. His commit-wording preference and yesterday's corrections are the sort of information that it carries from one session to the next.